**What Brek - Hotel Wholesale Booking covers, and what happens on brek.com**

Brek - Hotel Wholesale Booking, according to Brek's listing in the Claude marketplace, lets users do three things: search hotels, compare public and private wholesale rates, and book on Brek with transparent markups. The listing also names the steps that are finished on Brek's own website. Exact private prices, sign-in, payment and booking are, in its account, completed securely on brek.com.